Eligibility of Claude's thinking feature for HIPAA and for zero data retention is stated for a specific endpoint. Both statuses carry a limit: Covered Models face zero data retention restrictions, and thinking titles (status lines displayed during reasoning) are excluded from HIPAA eligibility. The scope of these statements is a single listed case, namely requests to `/v1/messages` that use `thinking`.